To keep Slack data answers tied to agreed definitions, a team can tell Claude: "answer from our governed models and the definitions in [data skills repo]. If the data isn't covered there, say it's unvalidated instead of guessing." The same message asks Claude to check which definition the team means whenever a metric is ambiguous, and to put the answer ahead of the number, its driver and any caveat. The wording belongs to the self-serve data starter instruction, beginning "@Claude remember for this channel:", in Anthropic's November 2026 Claude Tag guide for startups.